**How to retrieve a federation issuer from the Claude API with curl**

A federation issuer is an external OIDC identity provider registered with your organization. These steps fetch one through Get Federation Issuer, a beta organization endpoint of the Claude API.

**1. Obtain the right credential.** You need an OAuth access token that has the `org:admin` scope. One way to get it is this command:

```bash
ant auth login --scope org:admin
```

The other way is a workload identity federation (WIF) rule. An Admin API key will not work for this call.

**2. Have the issuer's ID ready.** The endpoint's only path parameter is `federation_issuer_id`, a string. These IDs start with `fdis_`, as in `fdis_01SDCCSbTxrXDpWc1phhtcfK`.

```bash
FEDERATION_ISSUER_ID=fdis_01SDCCSbTxrXDpWc1phhtcfK
```

**3. Send the request.**

```bash
curl https://api.anthropic.com/v1/organizations/federation_issuers/$FEDERATION_ISSUER_ID \
    -H 'anthropic-version: 2026-10-21' \
    -H "Authorization: Bearer $ANTHROPIC_API_KEY"
```

The variable name `ANTHROPIC_API_KEY` can mislead here. Whatever the variable is called, the bearer value has to be the `org:admin` OAuth access token from step 1.

**4. Adjust the headers if needed.** Two optional headers are accepted. `anthropic-version` is a string, and the request above sets it to `2026-10-21`. `anthropic-beta` is an array of AnthropicBeta values, and the request above leaves it out.

A successful call returns status 200 with the issuer as JSON.